**The life of an upload: stored, registered, usable**

An upload to the Claude Platform Plugins API does two jobs in order. The server stores the files as a version, and then it registers that version's skills with claude.ai, which is what lets members use them. When storage succeeds and registration does not finish, the response is `503` with `error_code: "registration_pending"`. Only a plugin that is not pinned (fixed to a chosen served version) can produce this error.

Registration runs again when the same files are uploaded once more. That upload goes ahead even if the response said `x-should-retry: false` and even if the first version's content scan still reads `processing`. Its shape depends on the request that failed:

- After **Create a plugin**, the plugin exists. The files go up as a version of `details.plugin_id`, since a second create returns `409 plugin_name_taken`.
- After **Create a version**, the version exists as `details.plugin_version_id`. The same request is sent again, after any `retry-after` wait.

The repair stores another identical version, normally served at once, and members can lose the plugin through content scanning as a result.

Success means continuing with the version in the new response. On a repeated `registration_pending`, the header now decides: `true` marks a temporary failure, so the caller waits for `retry-after` and tries again up to a limit of its own, and `false` means stopping and contacting support with the `request_id`.

The registered state itself cannot be read, as no field reports it, and other kinds of upload failure can also leave it incomplete. If members cannot use the skills, the version's scan and the plugin's installation settings are ruled out first. An unpinned plugin then gets these same re-upload steps.